**New spans and trace headers after upgrading the TypeScript AWS package**

An app with a registered global tracer provider may find SDK-created spans exported alongside its own traces after upgrading Anthropic's TypeScript AWS SDK package, and its requests carrying trace context headers from the global propagator. To turn this off, set an environment variable:

```sh
ANTHROPIC_OPEN_TELEMETRY=false
```

Passing `openTelemetry: false` to the client disables it as well. The behavior comes from native OpenTelemetry tracing support, which version 0.8.0 of the package in the `anthropic-sdk-typescript` repository added on 2026-10-14.